**When Claude's coordinates for an A4 scan need no conversion**

Whether boxes for an A4 page scanned at 130 DPI (1075×1520 px) can be drawn straight onto the file depends on the Claude model. The page's cost is 39 × 55 = 2,145 visual tokens. That exceeds 1,568, so standard-tier models shrink it to 924×1307 and report positions at that size. It falls below 4,784, so models with the larger budget keep the original size and their coordinates apply as returned. Those models belong to the high-resolution tier.